On a newly set up computer, a graduate student in clinical research begins looking for studies similar to her device idea and gets an error. She asks whether she can skip the missing piece and carry on.

She cannot. The clinical-trial-protocol skill in Anthropic's anthropics/healthcare GitHub repository depends on an MCP server, a component installed separately, for its research. Its error handling states: "No fallback available - MCP server is required for protocol research".

The problem is detected in Step 1, the step that finds similar trials, FDA guidance and published protocols. If the server is unavailable at that point, the skill displays an error with installation instructions and allows the user to retry after installing it. The student follows the displayed instructions, installs the MCP server and retries the step.